Claude Code usage by a Claude Platform on AWS organization is reported in the general usage view, and there is no dedicated screen for it. Two related capabilities are currently absent from this platform. One is the Claude Code workspace, which comes with automatic rate limits. The other is the Claude Code Analytics API. Both are exceptions to the feature parity that Claude Platform on AWS otherwise has with the first-party Claude API.